**Why can't I get the SDK's automatic refusal retry going on `MantleClient`? There's no `->beta` to call.**

The missing `->beta` is the reason. In the Anthropic PHP SDK, `RefusalFallbackMiddleware` retries `->beta->messages` calls, and through at least SDK 1.22.0 neither `MantleClient` (Amazon Bedrock) nor `Foundry\Client` (Microsoft Foundry) has `->beta`. On those two clients you write the refusal retry by hand: check the stop reason, then send the request again to a fallback model.

```php
$message = $client->messages->create(model: $primary, maxTokens: 16000, messages: $messages);

if ($message->stopReason === 'refusal') {
    $message = $client->messages->create(model: $fallback, maxTokens: 16000, messages: $messages);
}
```

On Bedrock, model IDs take an `anthropic.` prefix, as in `anthropic.claude-opus-5-5`, and Claude Fable 5.2 isn't available on `MantleClient`.